**Skill or prompt: the deciding test**

A skill in Claude Managed Agents (beta) lives on the filesystem, can be reused, and loads on demand. A prompt is narrower in reach: it is a conversation-level instruction meant for a one-off task. The test for choosing between them is repetition. Guidance that you would otherwise supply again across multiple conversations belongs in a skill, which removes the need to provide it repeatedly. Guidance for a single task fits in a prompt.